**Decision guide: effort, fast mode and data retention for Claude Fable 5.2**

Claude Fable 5.2 (`claude-fable-5-2`) is built for demanding reasoning and long-horizon agentic work. A team that considers it for a workload can settle the following questions in order.

**Can the organization use the model under its retention arrangement?** Claude Fable 5.2 requires 30-day data retention. Under legacy zero data retention, known as Legacy ZDR, the model is unavailable unless Anthropic has expressly authorized its use. This question comes first because it determines access.

**Does the design assume that thinking can be switched off?** If so, the design needs to change. Adaptive thinking, in which the model decides how much to think, runs permanently on Claude Fable 5.2, and the model offers no other thinking mode.

**Is the goal to adjust thinking depth, latency or cost?** Use the effort parameter, which is the control for all three. Its Claude API default on Claude Fable 5.2 is `high`. Pick a level workload by workload.

**Is the goal faster output, with room to pay more?** Fast mode fits that need. It delivers faster output from Claude Fable 5.2 in Messages API requests and carries premium pricing.

| Need on Claude Fable 5.2 | Answer |
| :-- | :-- |
| Turn thinking off | Not possible |
| Tune depth, latency and cost | Effort parameter |
| Pay a premium for faster Messages API output | Fast mode |
| Run under Legacy ZDR | Only with Anthropic's express authorization |